An advisor who has taken over a retiring colleague's clients finds uneven records. Some households have a policy document, some follow a model, and a few have only remarks from old meetings. He wonders what each portfolio will be measured against. The portfolio-rebalance-review skill in Anthropic's Claude for Financial Advisors plugin sets a fixed order for the governing reference that accompanies each drift, risk and concentration figure. First comes the band in the investment policy statement (IPS). Next is the risk profile of the assigned model. Last is a risk tolerance the household has actually stated, captured in meeting notes by the meeting-intelligence tool or the CRM. For a household with none of the three, the skill tells Claude to say "no stated reference on file". Claude is not to present the figure bare or invent a reference for it.